Connector errors in Claude are the messages shown on claude.ai or in the Claude desktop app when an MCP server used as a connector fails. They apply to both custom connectors and directory connectors. An error can appear at two moments: when a person connects the server and signs in, or later in a conversation when Claude calls one of the server's tools. The developer of the server usually sees them first, while testing it as a custom connector before submission. Once the connector is listed, its users get the same messages.